An agent that needs extra command-line tools inside its self-hosted sandbox gets them as packages installed in the image. In the Claude Managed Agents quickstart built on NVIDIA OpenShell, found in the `anthropics/claude-quickstarts` repository, those packages go into the `Dockerfile`. Running as root is not an option while making that change: OpenShell will not run a root workload. For that reason the `USER sandbox` instruction has to remain in the `Dockerfile` alongside whatever packages you add.